**Context before, insights after, comments on "why"**

Code in a Claude cookbook notebook should be preceded by context, followed by insights, and commented to explain "why". Falling short takes four recognized forms. A block may appear with no explanatory text ahead of it, or run with no account of what was learned. Comments may describe "what" the code does, although code should be self-documenting, or obvious code may be over-explained. The cookbook-audit skill in the anthropics/claude-cookbooks GitHub repository lists these as code presentation anti-patterns.